A screenshot saved as a local PNG file gets to the Claude API in two moves when the program is written in Rust. The file is first read asynchronously with Tokio, and its bytes then become one entry in the content array of a user message:

```rust
let screenshot = tokio::fs::read("screenshot.png").await?;
let question = MessageParam::user([
    ImageBlockParam::from_bytes(screenshot, Base64ImageSourceMediaType::Png).into(),
    ContentBlockParam::text("Describe this screen."),
]);
```

The image entry names its media type and ends in `.into()`. The constructor that accepts the bytes is `ImageBlockParam::from_bytes`, provided by the beta Anthropic Rust SDK.